The secure sign-in form in Claude's built-in browser, which collects login details and is designed to keep passwords out of the conversation, requires Claude Desktop on macOS or Windows. The built-in browser itself also ships for Linux (beta), but the form needs one of those two platforms. It isn't offered on every site or in every organization. When the form doesn't appear, the user should sign in on the site directly and should not type the password into the chat.